Adam Ward's sales briefing, generated with Claude Code for Anthropic's account executives, started out covering only events and webinars from one data source. Over time Ward worked with other teams across Anthropic marketing to enrich the data. As of his August 24, 2026 article, the briefing included blog articles, ebooks, customer stories, webinars, and events from Anthropic's partner ecosystem.